The `/brand-voice:discover-brand` command, part of Tribe AI's Brand Voice plugin for Claude Cowork, names nine platforms to search: Notion, Confluence, Google Drive, Box, SharePoint, Figma, Gong, Granola and Slack. Across whichever of these the user has connected, it looks for five kinds of material: brand guidelines, style guides, messaging frameworks, templates and conversation transcripts.